Sharing a Zoom whiteboard with new users or team chat channels, updating its collaborators, and removing one of them are all account-level operations in the classic OAuth scopes reference of the Zoom plugin for Claude (anthropics/knowledge-work-plugins). They sit under `whiteboard_collaborator:write:admin`. Looking up who collaborates on a whiteboard, through Get collaborators of a whiteboard, falls under `whiteboard_collaborator:read:admin`. The plugin's listing gives whiteboard collaborator scopes only in this admin form.